An indie developer making an Android app for virtual book clubs has one tangled function that enters the call, turns on media and cleans up afterward. When something goes wrong, he can't tell which stage a reader's session was in.

The partner-built Zoom plugin for Claude, stored in Anthropic's knowledge-work-plugins GitHub repository, offers a guideline for this in its Android Video SDK design guidance: "Treat join/start-media/leave as explicit state transitions." A state transition is a defined move of the session from one state to another. The guidance names three of them: join, start-media and leave. Applied to his app, joining the session becomes one distinct step, starting media a second and leaving a third. The same guidance says to keep Zoom Video SDK calls within a session controller or ViewModel boundary, so the SDK calls behind these three steps belong in that component rather than in the screens.